**memory-seed/incidents in "Ship Your First Managed Agent"**

The folder `memory-seed/incidents` belongs to Anthropic's "Ship Your First Managed Agent" workshop, which lives in the GitHub repository anthropics/cwc-workshops. It holds mock incident records for the fictional e-commerce stack used in the workshop. One file in it, `2026-02-11-INC-2101-cart-n-plus-one.md`, describes a made-up incident dated 2026-02-11 in which the cart service's p99 (99th-percentile) latency suffered. The cause was an N+1 query, meaning that a single batched database query had been replaced by one query per item. The workshop is a sample that is not maintained and does not accept contributions.